`system`, on a specialist agent in a Claude Managed Agents (beta) multiagent team, is kept narrow: it fixes what the agent may work on and the format of its report. A concurrency reviewer's prompt limits it to the files it is pointed at. It also requires each finding as file:line with the triggering interleaving and a suggested fix, plus a plain statement when nothing was found. As a Python SDK argument:

```python
system="Review only the files you are pointed at. Look for concurrency bugs: unsynchronized shared state, lock ordering, non-atomic read-modify-write, retries without idempotency. Report each finding as file:line, the interleaving that triggers it, and a suggested fix; say plainly if you found none."
```